Having to predefine every step was one company's experience with every other model, according to its CTO, who said that Anthropic's model "changed everything about how we build." He did not name the version, and he had selected Claude for its reasoning capabilities. The account appears on Anthropic's Problem Solvers page and comes from Kay Zhu, co-founder and CTO of Genspark.